An IT administrator at a marketing firm set up Cowork's activity export to record what employees type, and left model replies unselected. Browsing the logs, he finds full replies from Claude anyway and wonders whether his configuration failed to save.

This is the default behavior of Cowork monitoring, which exports OpenTelemetry events on Team and Enterprise plans. Content capture settings choose which content events carry: `userPrompts` covers user prompt text, and `assistantResponses` covers model response text. On Claude Desktop version 1.17377 or later, events that carry user prompt text also carry model response text by default, even when content capture doesn't include `assistantResponses`.

Leaving that category out therefore does not, on its own, keep replies out of the export on those versions while prompt text is being captured. If he wants no content in events at all, he should follow Cowork's "Send metadata only" steps.